**Where and how to carry out the add-a-route steps**

Adding a route to a Claude Enterprise MCP tunnel is done on each cluster or host that runs the tunnel stack. A route maps a name to an MCP server's internal URL. After editing the configuration, apply the change to the running tunnel stack as the final step. Deployments managed with Argo CD should have automated sync turned off while these steps are carried out.